An instruction for an agent whose session is already open in the Claude Managed Agents beta is wrapped in three layers in Python. The words go in a `text` block, that block goes in the `content` list of a `user.message` event, and the event goes in an `events` list.

```python
events = [
    {
        "type": "user.message",
        "content": [{"type": "text", "text": "Find the largest file in the working directory."}],
    },
]
client.beta.sessions.events.send(session.id, events=events)
```

The last line sends it, using `client.beta.sessions.events.send` with the session's ID in first position. Samples like this one generally need changes on Amazon Bedrock.